Secure the account, inspect every active tunnel, then pick up where you left off. That is the rhythm when a step in a Claude Enterprise MCP tunnel response directs you to verify certificates and tokens and an Owner's account could be compromised. If a later step asks for the same verification, a tunnel that already failed it can be skipped. The procedure that works this way is "Check each tunnel."